**Preparing a child safety program for transparency reporting**

Transparency reporting is the reason a developer on Anthropic's API might add logging while building a child safety program. Anthropic frames this as something to consider. Questions about what the law demands of a particular platform belong with that platform's own legal counsel. The logging suggestion appears in Anthropic's child safety guidance for developers, which is purely informational and carries neither legal advice nor Anthropic's endorsement.